**My understanding is that the Flourish MCP Server controls access to client information through permissions. Correct?**

That matches what the Flourish Financial listing in the Claude marketplace says. Its wording is: "Permission-based access ensures that client information is protected while giving firms the power of AI-driven discovery." So the listing presents permissions as the safeguard for client information, and it pairs that safeguard with letting firms use AI to explore their data. The Flourish MCP Server is the connector through which financial advisors reach Flourish client data from Claude, and this statement is the listing's own claim about it.